**Computer use: screenshot deletion**

Computer use, the beta Anthropic API feature through which Claude operates a computer's interface, collects screenshots from the display when a user prompts it. By default, Anthropic automatically deletes all of these screenshots from its backend within 30 days. The exception is a customer that has agreed to different terms with Anthropic, in which case the 30-day default does not apply.